**How to Look After Zapier Automations from a Claude Chat**

A Zap is a Zapier automation. The Claude marketplace listing for the Zapier connector says that Zaps use an event trigger, a schedule or a webhook, and that they keep running after the chat ends. Closing a conversation with Claude therefore does not stop a Zap, and the connector lets you manage your automations from chat.

1. **List what exists.** Ask Claude to list your automations.
2. **Check one.** Ask Claude to check a particular automation. Three of the connector's tools are named for runs: `list_workflow_runs`, `check_workflow_run` and `get_run_output`.
3. **Look at its trigger.** A trigger is the event that starts an automation. The four tools named for triggers are `search_triggers`, `get_trigger_fields`, `get_trigger_field_choices` and `get_trigger_run`.
4. **Pause, edit or delete.** All three can be done from chat, so you can halt an automation, change it, or remove it without leaving Claude.
5. **Review your connections.** You can see your connected apps and sign in to new ones.
6. **Choose enabled actions.** The connector lets you pick which actions are enabled.
7. **Save repeats.** When you find yourself asking for the same task again, save it as a Zapier skill.

The first four steps concern automations that already exist. The last three concern the apps, actions and saved tasks that you work with through the connector.